**Reading an artifact that isn't yours**

An artifact that does not belong to the user cannot be read without the user being asked first, and having auto mode on makes no difference to this. The Claude Code changelog records the behavior as a change in version 2.1.257 and names the two kinds of session where it applies: Cowork sessions and claude.ai cloud sessions.